At home, Mei has Claude tidy her Outlook.com calendar without having asked anyone's permission. At the logistics firm where she works, the same request goes nowhere. The difference lies in write actions, the ability of Claude's Microsoft 365 connector to make changes such as sending mail or updating files. With a personal Microsoft account, which can be connected on Free, Pro, Max, and Ultra plans, write actions in Outlook and OneDrive are available as soon as the account is connected. With a work or school account, administrators decide whether a person has them. If Claude can't take an action Mei needs at work, the people to ask are an Owner or her Microsoft administrator. On either kind of account, write actions are subject to per-user limits.